Prompt caching under zero data retention (ZDR) on Claude Platform does not store your prompts or Claude's outputs, with restrictions applying to Covered Models. What the cache keeps is KV (key-value) cache representations and cryptographic hashes of the cached content. These are held in memory for the cache TTL, which is the entry's lifetime, and they are promptly deleted after that lifetime expires.